**Q: The Claude Tag set-up call can be repeated, so I figured a second DELETE on the same Slack channel would also succeed. Will it?**

No, it returns 404. As soon as a Remove Slack Channel request returns (DELETE `/v1/organizations/claude_tag/slack_channels/{id}` in the Claude API beta), the channel's identifier returns 404, even though some of the deletion happens in the background. A repeated removal therefore gets 404, and retry logic should expect it. Two other cases are answered with 400: removing a group direct message, and removing a channel that holds configuration this API does not manage.